The number of requests that one replica sends upstream at once is 256 in the Claude apps gateway, as reported for Claude Code version 2.1.274 (September 17, 2026). Two additions in that version made the limit visible. A startup log line began showing it, and a gateway warning began to appear when a replica's open requests exceed the 256 it sends upstream.